**Four mistaken assumptions about administering plugins in Claude Enterprise**

The Plugins API manages a Claude Enterprise organization's plugins. The first three assumptions below concern organizations that use a customer-managed encryption key, at a time when that key is unavailable.

**"A rollback uploads nothing, so it will go through."** Rolling back and promoting both change the served version, which is the version that members are given. A served-version change returns `400` with `cmek_key_disabled` or `cmek_key_network_blocked` during the outage, even when the target version was stored long before.

**"Deleting never requires the key."** For a plugin in the library marketplace (the marketplace created by the organization's first upload), it does. The plugin's skills have to be withdrawn from claude.ai before the plugin goes away, and withdrawing them needs the key. The delete request can return `400 cmek_key_disabled`, in which case the plugin still exists.

**"If the status isn't 400, the request was not affected by the outage."** The same requests can also come back as `503`. A client that handles only the two `400` codes leaves part of the outage behavior uncovered.

**"One API shows both what changed and what members use."** These are separate products. Events emitted by the Plugins API, including `claude_plugin_served_version_updated` when the served version changes and `claude_plugin_deleted` when a plugin is deleted on its own, are queried on the Compliance API Activity Feed. Reporting on which plugins and skills members use, and how often, comes from the Analytics APIs. To see when a rollback was applied, query the feed. To see how much a plugin is used before retiring it, use the Analytics APIs.